For months, a laundromat chain's notification service has had Claude Sonnet 5.5 shorten machine alerts, with up-front reasoning switched off by this Python SDK argument on the Messages API:

```python
thinking={"type": "between_tools"}
```

Now the developer wants to move the service to Claude Sonnet 5.6 and is looking for the equivalent off value on the newer model.

Claude Sonnet 5.6 has none, because it always thinks. Code that turns off thinking fails on a model that always thinks, so the argument above has to come out of the request. The recommended starting point when moving from thinking off to Claude Sonnet 5.6 is `low` effort. Effort is the setting to lower for faster or cheaper responses, and at a low level Claude can still think about the occasional alert that is hard to interpret.